Lovable is presented in its Claude Marketplace listing as a way for everyone in a workplace to build things themselves. The listing names internal tools, landing pages, experiments and campaigns as what they can make with the app building platform. It says they can do so "without waiting for technical resources or competing with existing product priorities."